How many shop pages should one question open? The developer of an aquarium-equipment comparer decides on a handful, and so far has only written that wish into the prompt.

On the Messages API, the web fetch tool, which lets Claude retrieve webpages and PDFs, has a parameter for this: `max_uses` limits the number of fetches in a turn. It is also one of the controls for reducing data exfiltration risk.

Two cases fall outside the limit. Resumable Messages, which are in beta, let a turn be continued with a resumption token, and a turn resumed that way can exceed `max_uses`. Managed Agents have web fetch on by default in the agent toolset, but without `max_uses` at all. If the comparer later adopts either one, the developer cannot count on `max_uses` as a firm ceiling on pages opened.